**When srt starts reading `--control-fd`**

The Anthropic Sandbox Runtime (`srt`) starts reading `--control-fd`, its descriptor for config updates, only once the sandbox is up. An update written earlier waits in the channel, is not lost, and cannot be overwritten by the config the sandbox starts with. Such a line may be read while the command is still being wrapped, and it is then the config the command is wrapped with, filesystem rules included. Whether that happens depends on how long the wrap takes; on Linux, a deny glob over a large tree is long enough. A rule the command must start under belongs in the settings file.